Hive inspections in a beekeeping logbook often end with a sum, such as brood frames plus honey frames. The developer wants Claude to call a Go function for it and has started decorating a struct with tags to describe the two numbers.

Struct tags generate the schema in the beta tool runner. For a manual loop in the Claude Go SDK, an `anthropic.ToolParam` describes its inputs with a map, and no tags are needed:

```go
addTool := anthropic.ToolParam{
    Name:        "add",
    Description: anthropic.String("Add two integers"),
    InputSchema: anthropic.ToolInputSchemaParam{
        Properties: map[string]any{
            "a": map[string]any{"type": "integer"},
            "b": map[string]any{"type": "integer"},
        },
    },
}
```

Each key in `Properties` is an argument name. The two text fields differ: `Name` is a plain string, while `Description` is set through `anthropic.String`.